# Configuration review: managed settings for a Claude Desktop third-party deployment

An administrator of a third-party (3P) inference deployment proposed these managed-configuration values. Some devices were still on releases older than v1.49585.0.

| Setting | Proposed value |
|---|---|
| `sshTransport` | `system-openssh` |
| `coworkVmIpv6Enabled` | on |
| `codeSessionRetentionDays` | 4000 |
| `microsoftAuthBroker` | `required` |

**`sshTransport`: approve, noting it is beta.** Added in Claude Desktop v1.52386.0 (2026-09-10), it selects the SSH engine for Code sessions. `system-openssh` runs the device's OpenSSH `ssh` program, so the organization's own SSH setup applies, such as Kerberos sign-in, including on Windows. `builtin` uses the app's SSH library; unset or `auto` keeps the build's default.

**`coworkVmIpv6Enabled`: approve with a check.** Also from v1.52386.0, for macOS and Windows and off by default, it gives the Cowork workspace VM an IPv6 address and route through the device's own IPv6 connectivity. Confirm that `coworkEgressAllowedHosts` permits the IPv6-only hosts, because that setting still decides which hostnames the agent's tools may reach.

**`codeSessionRetentionDays`: change.** The range is 1 to 3650 days. This v1.52386.0 setting, like `chatSessionRetentionDays` and `coworkSessionRetentionDays`, deletes its surface's idle sessions and their files from the device; leaving it unset deletes nothing. Uncommitted Code work, Projects, Spaces and memory stay, and `sessionRetentionHold` suspends all automatic deletion, as a legal hold, for the users it is set for.

**`microsoftAuthBroker`: hold.** v1.49585.0 (2026-09-08) added `required`, which fails Microsoft 365 sign-in when the OS sign-in broker is unavailable, keeps the refresh token with the broker, and removes the token cache an earlier browser sign-in left on disk. Older versions read `required` as `disabled` (browser sign-in only), so wait until every device has updated.